**`sandbox.filesystem.disabled` in Claude Code**

`sandbox.filesystem.disabled` is a Boolean key in Claude Code's sandbox settings. At its default of `false`, filesystem isolation stays on. Setting it to `true` makes Claude Code skip filesystem isolation while keeping network isolation, so sandboxed commands can read and write the host filesystem without restriction. One exception applies: while the environment variable `CLAUDE_CODE_SUBPROCESS_ENV_SCRUB` is set to `1`, some filesystem limits remain in force. Because the key opens the whole filesystem, it is meant only for workloads you trust.

```json
{
  "sandbox": {
    "enabled": true,
    "filesystem": {
      "disabled": true
    }
  }
}
```